When every model, prompt or configuration tested on an eval for a Claude API application lands near 0%, it is tempting to conclude that the task cannot be done. More often the test cases are broken, or the grader that scores the outputs has a defect, so those two are the first suspects. Reading an across-the-board zero as a probable eval bug is part of the difficulty headroom check in the eval health checklist for Claude Platform.